One event that fails now and then won't take a Claude Managed Agents (beta) webhook endpoint offline, because any single `2xx` acknowledgment restarts the failure window. Disabling depends on an unbroken stretch of failing time rather than on a tally of failed deliveries. When failures do persist without a break for a sustained period, the endpoint is disabled with the reason `auto-disabled after sustained delivery failures`.